**Q: I finished the five-step RAG lesson in the Claude Academy Vertex AI course and it ran fine on the sample report. Can I count on the same approach for any real application?**

Not in every case. The five-step Python implementation in "Claude with Google Cloud's Vertex AI" covers the core RAG (retrieval-augmented generation) workflow: chunking text by section, embedding each chunk, storing the embeddings in a vector database, embedding the user's query, and searching for the most relevant chunks. It is a basic approach, and in real-world applications you may meet scenarios where it doesn't work as expected. The implementation leaves room for improvements, and later parts of the course explore those refinements.